Priya runs a tutoring platform whose video lessons are recorded straight into her company's Amazon S3 bucket. She wants to switch the feature off for a month and turn it back on later, and she wonders what she would lose.

Her recordings come from Zoom Video SDK BYOS (Bring Your Own Storage). According to the BYOS guide in the partner-built Zoom plugin of Anthropic's knowledge-work-plugins repository, toggling BYOS off deletes the recording metadata from the Recordings page. Deleting a storage location has the same effect. In both cases the recording files in her S3 bucket are unaffected.

The guide warns that both actions remove the metadata permanently, and that re-adding the same storage location won't restore playback in the Zoom portal. Priya would keep her files in S3, but she would lose portal playback for those lessons.